**The shape that every data-dependent skill reads**

All data-dependent skills in Claude for Manufacturing read one common data shape, and `custom-connector` maps onto that same shape as its target. The producer is the `data-consolidate` skill, and the handoff appears in two of the plugin's numbered skill chains, 1 and 3. The file in `shared/contracts/` that defines this shape is the contract `consolidated-dataset.md`.